The message card in Claude on Android is the link between a draft and the app that sends it. The user first asks for a draft, for example "Draft an email to my supervisor about the project update," and Claude prepares the content and shows a preview. Tapping the message card opens the messaging or email app. There the user reviews the pre-filled content, makes any changes that are needed, and sends the message as they normally would.